Coherence, relevance and factual accuracy are examples of the qualities of generated text that the summarization evaluation in Anthropic's claude-cookbooks repository assesses with the help of language models. The suite's BLEU and ROUGE scripts compare text with references, while these metrics rely on language models for the assessment. The custom Promptfoo evaluation that holds them is `llm_eval.py`.